Before each issue goes out, a newsletter platform has `claude-sonnet-5-5` open every submitted link to see where it leads. One submission begins with `data:`, and the team had expected the API to turn such addresses away.

Under the browser use tool (`browser_toolset_20260801`), the Claude API doesn't filter the URLs Claude opens and can't reject one for you. Your `navigate` handler must answer with an error result for any scheme besides `http` and `https`, including `data:`, `javascript:`, `file:`, and `chrome:`. Read the scheme from a URL parser, not from a string prefix. In TypeScript:

```typescript
function schemeAllowed(url: string): boolean {
  try {
    return ["http:", "https:"].includes(new URL(url).protocol);
  } catch {
    return false;
  }
}
```

Run this only after accepting `"back"`, `"forward"`, and `"reload"` and after treating a URL with no scheme as `https://`.